A customer that needs HIPAA, FERPA, or customer-managed encryption key (CMEK) coverage for its Claude usage in a partner's product is advised by Anthropic not to link its billing to that product. Requests made through such a link run in the partner's organization, which means the customer's own data retention settings are not applied, zero data retention among them. The warning concerns linked billing, which is in beta.